**Where to find the finished Kotlin MCP weather server**

Someone working through the Kotlin version of the Model Context Protocol (MCP) weather server tutorial may want the full program rather than its separate snippets. The finished code is published on GitHub, in the repository of the MCP Kotlin SDK itself, `modelcontextprotocol/kotlin-sdk`. On the `main` branch of that repository, the directory to open is `samples/weather-stdio-server`.